**The `anthropic-beta` header**

`anthropic-beta` is the HTTP request header that turns on beta features of the Claude API. Its value is the name of the beta, such as `mcp-client-2026-09-15` for one version of the MCP connector, which connects the Messages API to remote Model Context Protocol servers. When one request needs several beta features, list their names separated by commas:

```
anthropic-beta: mcp-client-2026-09-15,inline-tools-2026-09-15
```